To export all pages of a PDF as numbered JPEG files in Python, the loop can run over the document object itself. In the example from Anthropic's PDF skill reference (`skills/pdf/REFERENCE.md` in anthropics/skills), each pass renders one page with a scale of 1.5, turns the resulting bitmap into a PIL image, and saves it with `quality=90` under a name built from `i+1`. The iterable object is a `PdfDocument` from pypdfium2.

```python
pdf = pdfium.PdfDocument("document.pdf")  # import pypdfium2 as pdfium

for i, page in enumerate(pdf):
    bitmap = page.render(scale=1.5)
    img = bitmap.to_pil()
    img.save(f"page_{i+1}.jpg", "JPEG", quality=90)
```